**Q: How does my Zoom Meeting SDK app on Windows find out that raw share data has turned on or off?**

Through the `onRawDataStatusChanged` callback on your renderer delegate, the class that you derive from `IZoomSDKRendererDelegate`. It is called when the renderer status changes, and it receives a `RawDataStatus` value such as `RawData_On` or `RawData_Off`. The screen share example in the partner-built Zoom plugin, in Anthropic's knowledge-work-plugins repository, logs those two values and prints any other status in a default branch:

```cpp
switch (status) {
    case RawData_On:
        std::cout << "[Share] Raw data: ON" << std::endl;
        break;
    case RawData_Off:
        std::cout << "[Share] Raw data: OFF" << std::endl;
        break;
    default:
        std::cout << "[Share] Raw data status: " << status << std::endl;
}
```